Running a shell script and giving written instructions for an evaluation are the two jobs that hooks do in the advanced plugin example of the plugin-structure skill, found in the plugin-dev plugin of Anthropic's claude-plugins-official repository. Script hooks are declared with `"type": "command"` and a `command` field, while natural-language evaluations use `"type": "prompt"` and a `prompt` field. No hook in the example's `hooks/hooks.json` goes without its own `timeout` value. A script hook from the `enterprise-devops` example plugin:

```json
{
  "type": "command",
  "command": "bash ${CLAUDE_PLUGIN_ROOT}/hooks/scripts/quality/check-config.sh",
  "timeout": 45
}
```